The `totalVI_normalized` layer holds normalized RNA expression in the CITE-seq workflow described by the totalVI reference of the scvi-tools skill, part of Anthropic's Bio-Research plugin. CITE-seq combines RNA with surface protein data, and the trained totalVI `model` returns values for both, RNA first. To fill the layer, the reference keeps the first returned value and assigns the second, the protein output, to `_` so that it is discarded.

```python
rna_normalized, _ = model.get_normalized_expression(
    return_mean=True
)

adata.layers["totalVI_normalized"] = rna_normalized
```